**Q: We're about to change routing rules in Claude for Government, and several people will switch organizations. They're worried their Claude Desktop chats will vanish. Will they?**

Their desktop chat history is unaffected. The Claude desktop app keeps conversations on each person's own device, so moving someone from one Claude for Government organization to another leaves those conversations in place.

Other things do change in a move, and it's worth telling them ahead of time. Their active sessions end, they lose the seat and role they held in the old organization, and they are reseated according to the new organization's available seats. The account itself is kept.